A beekeeping-supply shop's product advisor was copied to a new server, and the developer retyped its secret from a handwritten note. Every call to Claude in Microsoft Foundry now fails with `401 Unauthorized`, and nobody remembers where the value originally came from.

That status, like the message `Invalid API key`, means the first job is verifying the API key. The correct value is shown in the Foundry portal:

1. Go to **Build** > **Models**.
2. Open the deployment that the advisor calls.
3. Select its **Details** tab and find the API key there.

Compare that key with the one configured on the new server and replace the server's copy if they differ. Applications that authenticate with Microsoft Entra ID have a different check for the same error: whether the access token is valid and unexpired.